`client.Beta.Organization.ClaudeTag` is a beta namespace in the Anthropic Go SDK that groups organization-level ClaudeTag services. It includes `SlackChannels`, `SlackWorkspaces` and `Bundles`. Each service calls endpoints under /v1/organizations/claude_tag/: `SlackChannels` uses slack_channels, `SlackWorkspaces` uses slack_workspaces, and `Bundles` uses bundles. All three have a `List` method.

```go
// GET /v1/organizations/claude_tag/slack_channels
client.Beta.Organization.ClaudeTag.SlackChannels.List(ctx, channelParams)
// GET /v1/organizations/claude_tag/slack_workspaces
client.Beta.Organization.ClaudeTag.SlackWorkspaces.List(ctx, workspaceParams)
// GET /v1/organizations/claude_tag/bundles
client.Beta.Organization.ClaudeTag.Bundles.List(ctx, bundleParams)
```